With an investor meeting ahead, a founder selling equipment to small breweries needs to size her market, prepare her slides and find the holes in her plan. Anthropic's "The founder's playbook: Building an AI-native startup" describes AI as an on-call expert and lists three uses that match her needs. Deep research covers competitive analysis, market sizing and financial modeling. Document drafting covers pitch decks, case studies, investor memos, PRDs (product requirements documents) and contracts. The third use is as a strategic thinking partner, for devil's advocate analysis, pre-mortems, scenario planning and roadmap optimization. Mapped to her week, the market estimate falls under deep research, the pitch deck under document drafting, and the test of her plan's weak points under the strategic thinking partner role.